Riders message a bike-share chat assistant to check a balance or end a stuck rental. Most turns involve a single lookup, occasionally followed by a second. The developer has heard that running tools from code saves money and is about to switch it on everywhere.

That feature is programmatic tool calling on the Claude API, where Claude calls tools from a script in a code execution container (`code_execution_20260120` or later). Sequential single-call workflows do not benefit from it.

Anthropic's internal evaluations on a production Claude model included τ²-bench, covering airline, retail and telecom domains, in which each turn makes one or two sequential tool calls. Scores did not change, and cost rose by roughly 8 percent.

The bike-share traffic has the same shape, so direct calls suit it: the developer omits `allowed_callers` from these tools or sets it to `["direct"]`.